A plain `docker compose ps`, with no `-p` flag, lists the replacement containers once a Claude Enterprise MCP tunnel host completes a no-gap move from one Compose project (`OLD`) to another (`NEW`). The closing command of the procedure writes the new name to `COMPOSE_PROJECT_NAME` in `.env`, replacing the earlier line:

```bash
docker compose -p "${OLD:?}" stop tunnel-client && docker compose -p "${OLD:?}" down &&
  sed -i."${NEW:?}" '/^COMPOSE_PROJECT_NAME=/d' .env && rm ".env.$NEW" &&
  printf '\nCOMPOSE_PROJECT_NAME=%s\n' "$NEW" >> .env && unset OLD NEW
```